# Comparing Three Groups of Companies Around Claude

Anthropic's partners page for Claude names three groups of outside companies. They are easy to confuse, but each has a different relationship to Claude.

| Group | Who belongs to it | Relationship to Claude |
|---|---|---|
| Cloud partners | AWS, Google Cloud, and Microsoft | Platforms on which companies access frontier Claude models |
| Services and reseller partner directory | Services partners and resellers | They help businesses buy, deploy and build with Claude |
| Powered by Claude directory | Businesses that use Claude | They build product experiences for their customers with Claude |

**Cloud partners** provide a place to reach the models. There are three of them: AWS, Google Cloud, and Microsoft. According to Anthropic, many of the world's leading companies access frontier Claude models on these platforms.

**Services partners and resellers** assist other businesses. Anthropic's services and reseller partner directory presents this network, whose members help with three activities: buying Claude, deploying it, and building with it.

**Powered by Claude businesses** are users of Claude. The Powered by Claude directory lists companies that rely on Claude to create what Anthropic calls "better, faster, and safer product experiences for their customers."

The two directories therefore answer different questions. A business seeking help with a Claude purchase or deployment consults the services and reseller partner directory, while a reader who wants to see who has built with Claude consults the Powered by Claude directory.